Why does the shutdown path of Anthropic's example Python async tool loop never reply to a held `wait` call? A held call is one that the loop deliberately leaves unanswered while a slow tool runs on the Claude Messages API, and the response containing it hasn't been saved at that stage. The loop postpones adding any response to `messages` until all of its calls have results, a rule that prevents an error during the hold from leaving an unanswered call behind.